**I assumed the security scan on Claude Enterprise holds on to a full copy of every skill it checks. Isn't that how a repeat upload comes back so fast?**

That assumption is mistaken. With skill and plugin scanning on Enterprise plans (in Claude, Claude Cowork, and Enterprise plugin marketplaces), the scanned copy of a skill or plugin is deleted after the scan finishes. Only two things are kept: the scan result, which is pass, warn, or fail, and basic metadata.

The speed you noticed comes from cached results. A first scan usually takes about one to two minutes, while uploading the same skill again returns a result almost instantly. During the scan itself, the contents are processed in a secure, isolated environment apart from your normal Claude sessions.